**A slow tool call between turns**

Suppose an agent on the Claude Messages API starts a build that runs for eight minutes before it can return a tool result. If the server was holding the conversation, that gap is too long: the stored conversation expires 5 minutes after the last request. An agent that keeps moving fares better, since each response that the API stores resets the timer. The API deletes the conversation at most 1 hour after its last use. These limits belong to message threads, a best-effort beta feature, so the agent needs its own copy to replay.